A developer at a toy manufacturer is adding a "recent activity" panel for the company's Claude organization to an internal operations page. He has AWS credentials ready and asks what must happen before his code can read anything.

The fit on Claude Platform on AWS is the Compliance API's Activity Feed, and the Compliance API has to be turned on first. That is done in the Claude Console and takes two things together:

1. the Admin role
2. the `UpdateComplianceSettings` IAM action

If the developer lacks either, someone who has both flips the switch. After the Compliance API is on, the panel can read the Activity Feed with AWS credentials. The same step opens up the Safety Cases API, also used with AWS credentials; the Safety Cases API is in beta.